**Helping an agent learn the STAAD.Pro API**

To help an AI agent ramp up quickly on the STAAD.Pro API, Bentley Systems says that its plugin in the Claude marketplace supplies three things: documentation, guidance and feedback. Dedicated tools carry them to the agent. This is the key feature that Bentley labels "AI-friendly" in its listing for the OpenSTAAD MCP Server, its MCP (Model Context Protocol) server for STAAD.Pro.